An analyst preparing a vendor comparison for her insurance company was unhappy with price lists alone. A cheaper token means little if the model solves fewer problems, so she wanted evidence of how three models perform when the spending on each task is equal.

Anthropic's changelog entry for Claude Opus 5 included a chart on this question. It plotted reasoning pass rate, the share of reasoning tasks a model gets right, and showed Opus 5 above both Claude Fable 5 and Claude Opus 4.8 at the same cost per task.

Two qualifications belong in her write-up. The chart is Anthropic's own. Its comparison also holds cost per task equal, so it describes results for the same spend; in the text of the same entry, Anthropic says Opus 5 gets close to the frontier intelligence of Fable 5 at half the price.